**Meeting notes: assigning system card reading before a Claude model evaluation**

*Agenda item.* Our services use several Claude Opus 4.x and Claude Sonnet 4.x versions, and we plan to evaluate Claude Opus 5.6 and Claude Sonnet 5.6. Each engineer will read the relevant system cards, which are Anthropic's detailed documentation of individual Claude models or pairs of models.

*Where the links come from.* Tomás pulled every address from the "Model cards" page of the Claude Platform docs, https://platform.claude.com/docs/en/resources/overview. Anyone who needs the system card or model card for another Claude model should look there first.

*Opus 4.x reading.* Hana noted that Claude Opus 4.1, 4.5, 4.6, 4.7 and 4.8 each have a card about that model alone. Their addresses follow one pattern, https://www.anthropic.com/claude-opus-4-N-system-card, with N equal to 1, 5, 6, 7 or 8. We run Opus 4.6 and Opus 4.8, so she reads two documents, ending in `claude-opus-4-6-system-card` and `claude-opus-4-8-system-card`.

*Sonnet 4.x reading.* Tomás takes both Sonnet versions in production:

- Claude Sonnet 4.5: https://www.anthropic.com/claude-sonnet-4-5-system-card
- Claude Sonnet 4.6: https://www.anthropic.com/claude-sonnet-4-6-system-card

*Candidate models.* The draft plan budgeted two documents for version 5.6. Hana corrected it to one, because the detailed documentation of Claude Opus 5.6 is in a card that covers Claude Sonnet 5.6 too: https://www.anthropic.com/document/claude-opus-5-6-sonnet-5-6-system-card.

*Actions.*

1. Hana reads the cards for Opus 4.6 and Opus 4.8.
2. Tomás reads the cards for Sonnet 4.5 and Sonnet 4.6.
3. Both read the shared card for Opus 5.6 and Sonnet 5.6, which brings the total to five documents.